A cleanup script at a hiking-trail guide app flags any API key with no Claude usage as safe to retire. It treats an empty `data` array from `GET /v1/organizations/analytics/usage` as proof of idleness, and that inference is unsafe.

The beta Usage and Cost Analytics API returns empty `data` in cases where spend wasn't zero. In one, nothing has landed yet for any part of the requested range, and the response shows `data_refreshed_at: null`. Data typically arrives within 4 hours and can take 24. In another, a filter value is wrong: an unknown ID or a misspelled `models[]` entry matches no rows and raises no error.

The script should stop when `data_refreshed_at` is null. It should also confirm its filter values, for instance by running the query unfiltered with `group_by[]=api_key_id` or `group_by[]=model` to see which values appear.